"Stay on the fallback model" is Claude Platform's advice for the turns that follow a fallback, which is a retry of a refused request on another model. The application sends the rest of the conversation to the model that answered instead of going back to the model that refused. Doing so saves an attempt that is likely to be declined again. The cost is that the first model is not used for those later turns.